**Q: What's the Claude API feature called where the model looks at a screen and moves the cursor itself?**

That is the computer use tool. It lets Claude work in a desktop environment autonomously by capturing screenshots and controlling the mouse and keyboard.

Its type string is `computer_toolset_20260801`, and it is an Anthropic-defined client toolset. "Anthropic-defined" means the member tools, such as `screenshot` and `left_click`, come already specified. "Client" means your application carries out each call in an environment you control. One limit to know early: the tool isn't currently available in Claude Managed Agents. Model support also varies, and some older models, such as Claude Opus 4.7, use the earlier `computer_20251124` version instead.